**Q: Is there something official that looks at my repo and tells me how to customize Claude Code for it?**

Yes. Anthropic's GitHub repository anthropics/claude-plugins-official contains the claude-code-setup plugin, and that plugin includes a skill called claude-automation-recommender. The skill analyzes a codebase and recommends Claude Code automations tailored to it, across five types: hooks, subagents, skills, plugins and MCP servers (integrations with external tools). Its frontmatter, the metadata block at the top of its SKILL.md file, gives the skill's name and lists the tools Read, Glob, Grep and Bash:

```yaml
name: claude-automation-recommender
tools: Read, Glob, Grep, Bash
```

The plugin's README shows prompts such as "recommend automations for this project" as a way to use it.